**Q: I've been going in circles on a job offer for a week. Can Claude help me talk it out rather than hand me a list?**

Try voice mode, Claude's spoken conversation feature, which is well suited to thinking and deciding. As you put your ideas into words, Claude follows the whole conversation and asks questions that show you what you're missing. That helps with a job offer, a business plan or any decision you can't settle.

It is also useful for capturing thoughts before they fade. After a meeting, talk through what happened as it comes back to you, and Claude keeps track of the pieces. The conversation saves like any chat, so later you can ask for the decisions and action items as text.